Kwame, a freelance integration consultant, is preparing a proposal for a retail client. The client wants to know which actions on the APIs themselves, apart from documentation, would be on offer in Claude: finding them, reading them, making new ones and bringing them into line with house rules.

He can answer from the Swagger listing in the Claude marketplace, which includes six API tools:

```
search_apis_and_domains
get_api_definition
create_or_update_api
create_api_from_prompt
scan_api_standardization
standardize_api
```

Going by their names, `search_apis_and_domains` and `get_api_definition` relate to finding and reading, `create_or_update_api` and `create_api_from_prompt` relate to making or changing APIs, and `scan_api_standardization` and `standardize_api` relate to standardization. The listing's description runs parallel: it says Swagger can search an API library, generate APIs from natural language, and automatically standardize and fix non-compliant APIs.